**Avoiding mismatched numbers when publishing a local MCP server**

To prevent confusion, a local Model Context Protocol (MCP) server published to the MCP Registry (currently a preview) should carry the same version number as the package beneath it. Take an npm package released as `1.2.3`, described by this entry in the `packages` array:

```json
{
  "registryType": "npm",
  "identifier": "@my-username/my-server",
  "version": "1.2.3",
  "transport": {
    "type": "stdio"
  }
}
```

The matching value is then set at the top level of `server.json`, in the server's own field: `"version": "1.2.3"`.